The Google Docs plugin in the Claude marketplace operates on documents that the user links to. Its listing states the scope this way: "Claude works on documents you link to." Two further actions call for a second connection. To have Claude find documents by name, or to have it create new documents, the user connects Google Drive in addition to Google Docs.